**How do I look up one specific customer-managed key config in my Anthropic organization?**

I have the ID of an external key we set up and just want to see its details, not anything else.

Use the Get External Key endpoint of the Claude API: `GET /v1/organizations/external_keys/{external_key_id}`. Put the ID in the path and you get back that single external key config, meaning the CMEK configuration record, provided it is in the organization you are calling as. The lookup is limited to the caller's own organization. The endpoint sits in the beta organization part of the Claude API reference, so treat it as a beta feature when you build on it.